An extra entry has appeared in the admin console of an orchestra's scheduling assistant. The link between Claude and the rehearsal calendar ran all season, a developer reran the installer's setup step yesterday, and now the list of trusted certificates is longer than anyone remembers.

The link is a Claude Enterprise MCP tunnel, and two findings together explain the entry. First, the install worked before. Second, an Owner (Owner or Primary Owner) opens the tunnel's page from **Organization settings > Tunnels** in claude.ai and finds under **Certificates** that setup added a new certificate authority (CA). When both hold, the stored CA was lost, and the repair called "Switch to a CA that setup added" applies. One finding alone doesn't meet the condition. For a research preview tunnel, the repair applies only on release 3.0.0 or later.